An engineer at a cosmetics company uploaded five new plugins into a fresh company collection in Claude and wrote no access rule for any of them. Now she wants her onboarding script to print what organization-wide rule those five have. The same script breaks on an employee's personal collection, where the value is missing.

The field to read is `default_installation_preference` on the marketplace object in the Plugins API, which is for Claude Enterprise organizations only. On an organization marketplace, it is the organization-wide value for every plugin in it that has no setting of its own. If nobody ever set it, the value is `not_available`, and that is what her five plugins get. On a personal marketplace, the field is `null`, so the script must accept that case.

She fetches the object from `GET /v1/organizations/plugin_marketplaces/{marketplace_id}` with an Enterprise Admin API key that has `read:plugins`.